**Q: New here. If I type `/claude-api latency-optimize`, do I get a write-up about latency? What do I put after it?**

It isn't meant to produce a document about latency. The subcommand works on time per completed task in a Claude API project, and its goal is either a shorter wait you can trust or a straight answer to what you asked.

Whatever you write after it is taken as your request, so you won't be asked to repeat it. That can be a path, a change to try, a target or a question:

```
/claude-api latency-optimize src/summarizer
/claude-api latency-optimize would caching shorten our wait?
```

A latency request made in plain words, without the subcommand, is read the same way when it leads to this workflow.